**Two things not to assume are stable after a Zoom wrapper upgrade**

Option names and returned numeric meeting codes both need attention when a React Native app moves to a new version of the Zoom Meeting SDK wrapper. Names of options should be checked again at every wrapper upgrade. Numeric meeting codes that come back should be handled as behavior that belongs to a particular version. This advice comes from the "Version Drift Guidance" document of the Zoom plugin, the partner-built Claude plugin for Zoom integrations hosted in Anthropic's knowledge-work-plugins GitHub repository.